Suppose Claude zooms in during computer use on the Claude API and then requests a `left_click`. The position it gives is measured against the full screenshot your application returned, not against the zoomed image. That rule governs coordinates in the computer toolset, `computer_toolset_20260801`. A related constraint applies to the captures themselves: they have to be inside the model's image limits before they are returned.